**Q: My Zoom Team Chat chatbot has to let users pick from a list and also type in a bit of text. How do I write those two in a message card?**

The Zoom plugin's message card reference has an interactive component for each. A select menu is the `dropdown` component, and its options go in an array named `select_items`, where each option has a `text` and a `value`:

```javascript
{
  "type": "dropdown",
  "select_items": [
    { "text": "Option 1", "value": "opt1" },
    { "text": "Option 2", "value": "opt2" }
  ]
}
```

A text input field is the `form_field` component:

```javascript
{ "type": "form_field", "editable": true, "text": "Enter your name" }
```

Watch the array name on the dropdown, since `actions` and `fields` use `items` while `dropdown` uses `select_items`. The reference limits a dropdown to 100 options.